A greenhouse monitoring dashboard needs Claude to run code over a file of sensor readings. The developer has uploaded the file with the Claude Files API, and is about to copy the JSON she uses for PDFs, with the file ID nested inside `source`. Sending a file to Claude's code execution tool takes a different shape, the `container_upload` content block:

```json
{
  "type": "container_upload",
  "file_id": "file_011CNha8iCJcU1wXNR6q4V8w"
}
```

Here `file_id` sits at the top level beside `type`, and there is no `source` object. The `document` and `image` blocks of the Messages API differ: they wrap the reference as `"source": {"type": "file", "file_id": "..."}`. If her helper function builds all three kinds of block, it needs a separate branch for `container_upload`. The `file_id` value is the `id` from the upload response.